**400 error saying web fetch is not enabled**

*My Messages API call includes the web fetch tool and now fails with a 400 `invalid_request_error` saying web fetch is not enabled. My code didn't change. What happened?*

That error is what the API returns when web fetch is turned off for your organization. An organization admin controls this on the Capabilities page of the Claude Console (https://platform.claude.com/settings/capabilities). While it is off, any Messages API request that includes the tool fails this way. Ask an admin to turn it back on, or drop the tool from your request. Once web fetch is on, the same page also lets the admin define allowed or blocked domains for it.